Mei is upgrading the data validation library in her clinic-scheduling backend to its second major version. Everything passes except the part that calls Claude, where the Anthropic Python SDK has been frozen at version 0.3.9 since August 2023.

The library is Pydantic, and the Anthropic Python SDK added support for Pydantic v2 in version 0.3.10, released on 2023-08-16, one release after the version Mei has. That makes 0.3.10 the minimum for her migration. A second release is worth including: version 0.3.14, released on 2023-10-11, added forwards-compatible Pydantic methods to the client. Choosing at least 0.3.14 gives her both the Pydantic v2 support and those methods. If she mainly wants SDK objects as dictionaries or JSON, the `to_dict` and `to_json` helper methods came to the SDK's models in version 0.24.0 (2024-04-09).